Prefetching what the application already knows applies to Claude API agent tasks whose first tool calls are predictable. The application runs those tools ahead of the first model call and includes their results in the first user turn. There are costs to watch: the calls that remain carry more input tokens, and the first call may think before it produces output. Evaluate the change on the typical wait and on the slow tail, and add time to first visible output whenever a person is waiting on it.